Ashok Hussain is planning a new system to collect sensor readings from factory machines, and nothing is built yet. He has to decide how the readings get loaded and how the tables are modeled for the questions the plant managers will ask. In the ClickHouse Best Practices plugin for Claude, the clickhouse-architecture-advisor skill is written for this stage. Its description marks it "MUST USE" when designing ClickHouse architectures, selecting between ingestion or modeling patterns, or translating best practices into workload-specific system designs. Ashok's choices about loading and modeling are the second case, and fitting general advice to a sensor workload is the third. The description also says the advisor complements the plugin's clickhouse-best-practices skill, which is the one meant for reviewing schemas, queries and configurations.